"Proposed" is the tag on a diff whose change has the status "not tried" in the options table of a measured latency search, where many changes to a Claude API workload are weighed on an eval. It is one of three tags, the others being "measured" and "quality not checked". All three follow from the status recorded in the table. The statuses kept, dropped and can't tell lead to the other two tags, depending on whether the change has met the eval.